The Claude Sonnet 5.5 system prompt page is part of the Claude Platform release notes. It publishes the system prompt that Claude Sonnet 5.5 uses on claude.ai and in the Claude apps. Its address is https://platform.claude.com/docs/en/release-notes/system-prompts/claude-sonnet-5-5, and the final path segment matches the model's Claude API ID, `claude-sonnet-5-5`. The published prompt is the one used on those two surfaces, claude.ai and the Claude apps.